A solo general counsel at a startup is answering setup questions for his legal assistant. Asked what size of issue matters to him in a deal review, he types "standard materiality thresholds" and expects to move on.

The cold-start-interview skill, in the corporate-legal plugin of Anthropic's claude-for-legal repository, tells Claude not to accept that as finished. One of its listed failure modes is "Don't write generic placeholders." When an answer is vague, and that phrase is the skill's own example, Claude is to ask what it means in numbers.

The reason concerns the practice profile, the config file that records the team's positions for the plugin's skills. In the skill's words, "The practice profile is only useful if thresholds are actual thresholds." He should come ready with the actual figures his company uses.